A developer at a travel company knows that his Claude agent sends too many tokens per request. He has been shortening tool descriptions by hand and deleting old results with his own code, and he wants to know what exists for this job.

Three features make an AI agent's requests to Claude smaller, and each one removes a different kind of content from what Claude reads:

- Tool search cuts tool definitions, the text that tells Claude what each tool does. A definition stays out until Claude looks that tool up.
- Context editing, which is in beta, cuts tool results that Claude no longer needs by replacing the oldest ones with placeholder text.
- Programmatic tool calling cuts tool results that Claude never needed to read. Claude writes code that calls the tools, and only the code's final result reaches Claude.

His hand-trimmed descriptions point to tool search, and his deletion code points to context editing.